The teacher keeps the final say over what students see, even when Claude has done the analysis and the planning. After receiving a folder of scores, attendance and grouping notes, Claude comes back with a report on the class along with a lesson that assigns personalized work to each student group, and the teacher chooses what to use. This division of labor is how Claude for Teachers handles a class data folder.